A reply from the Claude API arrives in Python as a list of typed objects rather than one string, so reading `.text` from an element without checking it first is a mistake. An element may be a `ThinkingBlock`, a `ToolUseBlock`, a `TextBlock` or another kind. The Anthropic Python SDK exposes this list as `response.content` on the result of `client.messages.create`, and the attribute to test beforehand is `.type`:

```python
for block in response.content:
    if block.type == "text":
        print(block.text)
```